**Q: I'm building one database table for several Claude activity types. Which columns do they share, and which can be empty?**

A: In the Claude Compliance API feed (`GET /v1/compliance/activities`), activities such as `tunnel_token_rotated`, `two_step_verification_method_added`, `user_consent_recorded` and `claude_user_role_updated` have these fields in common:

- `actor`: required. It takes one of several object shapes, for example `APIActor`, `UserActor` or `UnauthenticatedUserActor`.
- `id` and `created_at`: optional strings.
- `organization_id` and `organization_uuid`: optional strings that can also be null.

Of these five, only `actor` is required, so allow empty values in the other four columns. Each activity type then adds its own fields, such as `tunnel_id` on `tunnel_token_rotated` or `user_email` on `claude_user_role_updated`.